A data engineer, Amara, runs PyPDF over her marketing team's campaign review decks to get text for a downstream model. That model keeps failing on questions whose answers sit inside bar charts and line graphs.

Packages like PyPDF can extract text from slide decks, but decks heavy with charts and graphs often make them a poor choice, because models struggle to access the information they need. The Claude Cookbook recipe "Working with charts, graphs, and slide decks", whose examples run on `claude-sonnet-5-5`, says Claude's vision capabilities produce a much higher quality text representation of a deck than normal PDF text extraction allows.

Amara can replace her extraction step with a Claude API call through the Anthropic Python SDK. She sends the PDF as a base64 `document` block, which Claude processes using both extracted text and vision, and asks for a start-to-finish narration describing every visual element and number.